**A TRES Finance platform that runs on default settings**

If a platform has no custom overrides, it uses defaults, and a settings lookup such as `platformSettings(platform: ETHEREUM)` in the TRES MCP GraphQL API shows this by returning empty results. Claude is told to treat the empty response as normal and to let the user know that the defaults are in effect. That reading of an empty `platformSettings` result comes from the tres-settings-management skill in the TRES Finance plugin for Claude Code.